**Upstream order and access for a role-signed Bedrock account**

Built-in model names can be routed to a Claude apps gateway upstream that signs Amazon Bedrock requests with an assumed role, and those requests carry that role too. Putting the upstream at the end of `upstreams` is the advice unless its AWS account is meant to serve built-in models as well. Access is open to all admitted developers when the upstream has no `groups` list, while model choice per developer is restricted through `availableModels` in a `managed` policy. These points apply to upstreams with `assume_role`, which needs Claude Code v2.1.281 or later.